**Q: Our planners search by the part numbers they know. After Claude for Manufacturing's `data-consolidate` skill cleans up identifiers, the original spelling is still in the dataset, right?**

Yes. One of the two hard rules for normalization in the skill's join-keys reference is "Compare on the normalized form; store and display the original." The normalized form is the cleaned-up version used for matching records between systems.

The consolidated dataset carries each source system's own identifier verbatim alongside that normalized key, and the skill tells Claude never to overwrite a source identifier with a normalized one. The stated reason matches your case: a plant person searching for `PN-4471-B` in their own vocabulary must find it.